Tomás leads a mobile team in which developers use different operating systems and shells. He has been holding back edits to the project's CLAUDE.md instructions file and considering identical machines for everyone, afraid that such differences stop their Claude Agent SDK sessions from reusing a cached system prompt.

Neither precaution is needed. CLAUDE.md content and environment details such as the working directory, platform, shell, and OS version don't affect the system prompt cache, because Claude Code delivers them in the conversation, not in the system prompt.

What does vary inside the `claude_code` preset (the Claude Code CLI's system prompt) is the auto memory location, which differs across users, machines, and checkouts. If Tomás wants a shared cache entry, that is the thing to address, with `excludeDynamicSections: true` on the preset object in TypeScript (v0.2.98 or later) or `"exclude_dynamic_sections": True` in Python (v0.1.58 or later).